Any Claude Platform workload that is limited to HIPAA-eligible features has to do without Claude's built-in URL retrieval. That retrieval comes from the web fetch tool (`web_fetch`), which reads webpages and PDF documents, and its HIPAA entry says "Not eligible". The tool's other entry can mislead a quick reader, because for zero data retention it says "Eligible", subject to restrictions on Covered Models. Only the HIPAA entry answers the HIPAA question.